# Decision Guide: Attach a Vercel KV Store or Not?

The Vercel self-hosted sandbox quickstart in `anthropics/claude-quickstarts` starts Vercel Sandboxes for managed-agent sessions from a webhook function, `api/webhook.ts`. One optional choice changes how it treats a session with several turns: whether a Vercel KV store is attached.

**Why the choice exists.** The quickstart notes that Vercel Sandbox offers no tag API and no get-by-name API. Reusing a session's sandbox on a later delivery therefore requires state kept somewhere external, and the quickstart uses Vercel KV for it.

**Attach KV if an active session should keep its VM across turns.** With a store attached and both `KV_REST_API_URL` and `KV_REST_API_TOKEN` set, the function records `session_id → sandbox_id`. When the next `run_started` event arrives, it reuses the sandbox if that sandbox is still running, and it calls `extendTimeout()`.

**Skip KV if a new sandbox per delivery is acceptable.** Every delivery then creates a fresh sandbox. Correctness is not at stake: `SessionToolRunner` dedups tool calls, so a duplicate runner wastes resources but does nothing wrong.

**Do not expect KV to preserve files.** When a sandbox starts, the function creates `/mnt/session` and `/workspace`, and it uses `/workspace` as the workdir, as the other self-hosted variants do. Both are plain directories. Vercel Sandbox has no volume API, so nothing backs them with persistent storage, and the working tree is gone once the sandbox stops. KV stores which sandbox belongs to which session; it helps only while that sandbox is running.